Sorting Claude Tag domain entries by kind from the Activity Feed means handling three cases: entries that allow, entries that block, and entries that require approval. In the events `ccr_agent_proxy_rule_created` and `ccr_agent_proxy_rule_updated`, these cases are written as `allow`, `deny` and `require_approval` respectively, and the field that carries the value is `action`. The feed records such changes only while the Compliance API is on for the organization. The Claude Tag API is a beta feature for Claude Enterprise organizations only.